Fetching Anthropic's Pricing page keeps failing from the build machine where an engineer is costing a real-estate listing generator. He needs per-token rates and would rather not guess.

If his organization has a credential for the Usage and Cost Analytics API (individual accounts have none), he can derive effective realized rates, meaning the price per token the organization actually paid. Two report endpoints supply the parts, and reading them consumes no tokens:

```
GET /v1/organizations/analytics/cost
GET /v1/organizations/analytics/usage
```

He divides the `/cost` amounts, which are in cents, by the matching `/usage` token counts over the same date range. Both ends fall on UTC midnights, with `ending_at` no later than the earlier `data_refreshed_at` value. He groups both reads by `model` and `service_tier`, groups `/cost` by `token_type` too, and drops `priority` rows. His report should state that the Pricing fetch failed.